Before starting deep debugging on a Zoom Video SDK integration in Unity, a developer can run a short set of preflight checks. The partner-built Zoom plugin for Claude, found in Anthropic's knowledge-work-plugins repository on GitHub, keeps those checks separate from the skill's entrypoint, `SKILL.md`, and presents them as a recommended convention that the skill does not require. They are in `skills/video-sdk/unity/RUNBOOK.md`, titled the Video SDK Unity 5-Minute Preflight Runbook.